**Q: Are the Organization API endpoints still pre-release in the C# SDK? I want per-user cost numbers for an internal report.**

They are generally available. Version 12.52.0 of the Anthropic C# SDK, released on 2026-09-30, made the Organization API endpoints GA. That release also added what you need for your report: per-user usage and cost reports, as part of the Admin API analytics.

Several other Admin API areas arrived in 12.52.0 as well:

- Claude Enterprise analytics
- Spend limits
- RBAC (role-based access control) groups and roles
- Plugins and Plugin Marketplaces

A C# project on 12.51.0 (2026-09-28) or older predates all of these, so reference 12.52.0 or a later version before you write the reporting code.